Priya teaches online cello lessons and hired a freelancer to build her a Windows app on the Zoom Video SDK. During testing, the mute button did nothing when she clicked it right after a student session opened.

The Video SDK Windows troubleshooting guide in the partner-built Zoom plugin (in the anthropics/knowledge-work-plugins repository) lists this as "Cannot mute/unmute". Its stated cause is trying to control audio before the audio is connected. The fix is to wait for the `onUserAudioStatusChanged` callback, which the app's delegate class overrides, and to check the connection flag there:

```cpp
void onUserAudioStatusChanged(...) override {
    if (user->getAudioStatus().isAudioConnected) {
        // Now safe to mute/unmute
    }
}
```

Her freelancer should mute or unmute only once `user->getAudioStatus().isAudioConnected` is true.